**Structured outputs, strict tool use and async tools: limits unrelated to provider**

Structured outputs, strict tool use and async tools are generally available on the Claude API, Claude Platform on AWS, Amazon Bedrock, Vertex AI and Microsoft Foundry. Each carries a limit that does not depend on the platform. Structured outputs and strict tool use cannot be used with Claude Fable or Claude Mythos models in a CMEK organization. Async tools apply to custom tools only.